Test and CI is the most painful bottleneck for engineering teams moving to an AI-native software development lifecycle, in the experience of Anthropic's Deputy CISO. His view supports a broader caution: clearing the stage where work waits longest frequently brings another bottleneck into view. Both the warning and the Deputy CISO's observation appear in Anthropic's December 17, 2026 article "The path to an AI-native SDLC".